**Sandbox won't start on Ubuntu. Does Claude Code tell me why?**

For one specific cause it does, starting with Claude Code 2.1.310 on Linux. Ubuntu has an AppArmor restriction on user namespaces that can keep bubblewrap from starting Claude Code's sandbox. When that restriction is what blocks bubblewrap, version 2.1.310 names it and explains how to lift it.

The explanation appears in two places: the `/sandbox` command and the sandbox warning shown at startup. The improvement covers the case where the AppArmor user-namespace restriction is the obstacle, so run `/sandbox` or read the startup warning to see whether it is named on your machine.